Printing Claude's answer takes a loop in the Java, PHP and Ruby quickstarts for the Claude API, which go through the reply's content blocks and select the text ones. Ruby shows the pattern:

```ruby
message.content.each do |block|
  puts block.text if block.is_a?(Anthropic::Models::TextBlock)
end
```

The quickstart for the Anthropic Rust SDK does the job in a single line, because the returned message has a method that gives its text directly. That method is `message.text()`.

```rust
println!("{}", message.text());
```